# Worked example: a photo inspection chat that grows all day

Picture a property inspection app built on the Claude Messages API in spring 2026. An inspector uploads photos room by room and asks questions, so one conversation gathers 320 images and dozens of turns. The team chose Claude Sonnet 4.6, which supports extended thinking and the 1M token context window.

**Step 1: check the image count.** Under the earlier media limit of 100, a request holding 320 photos was too large. On March 13, 2026, the limit rose to 600 images or PDF pages per request when using the 1M token context window, which left room for 280 more.

**Step 2: cache the growing history.** Automatic caching, launched for the Messages API on February 19, 2026, required a single `cache_control` field in the request body. The system cached the last cacheable block and moved the cache point forward as the conversation grew, so the team wrote no code to reposition breakpoints after each upload.

**Step 3: confirm the platform.** At launch, automatic caching was available on the Claude API and Microsoft Foundry. The app called the Claude API directly, so it qualified. Block-level cache control remained usable alongside the automatic mode, leaving fine-grained optimization open for later.

**Step 4: handle thinking blocks.** The inspector's screen showed only answers, so requests used this setting, introduced on March 16, 2026:

```
thinking.display: "omitted"
```

Responses still included thinking blocks. Each had an empty `thinking` field and kept its `signature`, which was preserved for multi-turn continuity. The app therefore stored those blocks in the conversation history even though they had no text to show.